**Q: Python MCP server. How do I log from inside a tool?**

Use Python's standard `logging` module to write to stderr. Create a logger, create the Model Context Protocol server with `MCPServer`, and call the logger inside an async function decorated with `@mcp.tool()`:

```python
import logging

from mcp.server import MCPServer

logger = logging.getLogger(__name__)

mcp = MCPServer("reports")


@mcp.tool()
async def fetch_report(report_id: str) -> str:
    """Fetch a report by id."""
    logger.info("Fetching report %s", report_id)
    return f"Report {report_id} is ready."
```

On the stdio transport, the host application captures stderr automatically, and logs must stay off stdout because they interfere with the protocol there. On Streamable HTTP the client does not capture stderr, so use your own log aggregation or OpenTelemetry.